**`tool_use_id` and `custom_tool_use_id` for run-thread calls**

`tool_use_id` and `custom_tool_use_id` are the only identifiers a client needs when it answers a tool call from a dynamic workflow run's thread in Claude Managed Agents (beta). Three kinds of call reach the client this way: a custom tool, a tool confirmation, and a sandbox tool on a self-hosted sandbox. All of them show up on the stream of the primary thread, which is the session-level event stream. To see which run thread made the call, read the event's `session_thread_id`; the answer doesn't have to include it.